A client downloading a Claude Enterprise file from the Compliance API can check and name it from the response headers. To verify the bytes served, compare their MD5 digest with `Content-MD5`, which is base64-encoded as RFC 1864 specifies. The name arrives percent-encoded in RFC 5987 extended form, even when it is plain ASCII, as `Content-Disposition: attachment; filename*=utf-8''<percent-encoded filename>`. The MIME type recorded for the stored content is in `Content-Type`. The binary body is always streamed with `Transfer-Encoding: chunked`.